**Overfitting in an eval hill-climb**

Overfitting, in the `/claude-api hillclimb` loop for a Claude-powered app, describes a change that fits the cases read during iteration and does not carry over to the rest. The eval has a train split, whose failures an analyzer subagent reads, and a test split, whose change from the starting point is the result that counts. The sign is a train score that went up while the test score did not. The response is to revert the change and try a different angle in the next round.